Year-over-year gains of 110% in code submissions, more than 100% in merged code and nearly 75% in deployments were recorded in Q2 2026 at a company that had rolled out Claude Code to its engineers. Rollbacks fell compared with the prior year, so quality rose along with output. Anthropic reports these numbers in its case study on Mercado Libre, the Latin American e-commerce and financial technology company.